The chief operating officer of a regional freight company has three teams asking to try AI next quarter, and she wonders whether to approve them all right away. Chapter 06 of Anthropic's Enterprise AI Transformation Guide, titled "Your AI transformation starts today," puts a step ahead of that approval. It advises an honest evaluation of where the organization stands before it embarks on its first few pilots. The chapter's reasoning is that successful transformation begins with an accurate assessment of current capabilities and a clear understanding of the path forward. To make the evaluation, she can use the chapter's organizational readiness matrix, which scores the company on eight dimensions, such as executive commitment and data infrastructure. The total then points to a path, including how broadly to pilot.